**`client.organization.rbac_groups.members.remove` (Anthropic Python SDK)**

`client.organization.rbac_groups.members.remove(user_id, *, rbac_group_id)` removes a user from an RBAC (role-based access control) group. The Anthropic Python SDK sends DELETE /v1/organizations/rbac_groups/{rbac_group_id}/members/{user_id} and returns `DeletedRBACGroupMember`. The `*` in the signature matters: `user_id` is positional, and `rbac_group_id` has to be supplied as a keyword argument.

```python
result = client.organization.rbac_groups.members.remove(
    user_id, rbac_group_id=rbac_group_id
)
# DeletedRBACGroupMember
```